Suppose Claude Code produces a 400-line diff that turns out to be wrong. The user reverts it, spends turns explaining the mistake and has it generated again, so thousands of tokens are paid twice on top of those explanatory turns. A step costing only a few hundred tokens guards against this expense: asking Claude for a plan before the large change begins, so that errors can be corrected before any code is written.